The search-strategy skill of Anthropic's enterprise-search plugin maps enterprise filters to the syntax of `~~chat`, the placeholder that stands for the connected chat tool. The filter `type:thread` becomes `is:thread`, and `type:file` becomes `has:file`. An author filter such as `from:sarah` is written as `from:sarah` or as `from:<@USERID>`. The `in:`, `after:` and `before:` filters carry over unchanged, as this keyword query from the skill shows for two of them:

```
query: "aurora in:#engineering after:2025-01-15"
```